**A Claude Code `plugin.json` has to list version, description and author before it counts as valid, right?**

No. The minimal plugin example in the plugin-structure skill of Anthropic's plugin-dev plugin (repository anthropics/claude-plugins-official) describes a minimal manifest as carrying only the required `name` field. Its entire `.claude-plugin/plugin.json` file is this:

```json
{
  "name": "hello-world"
}
```

Version, description and author do have a place in the manifest, but the example treats them as metadata that you add later when you extend the plugin. For the bare-bones hello-world sample, the name alone is what the manifest holds.